**Q: Which quality clauses does the supplier-quote-request skill cover? Just the list, please.**

The `quality-clauses.md` reference file of the supplier-quote-request skill, part of the Claude for Manufacturing plugin, lists nine quality clauses. Each is a requirement a supplier must meet to be allowed to ship a part:

1. Certification
2. Material certification
3. First article inspection
4. PPAP submission (the automotive production-part approval package)
5. Certificate of conformance
6. Right of access
7. Change notification
8. Record retention
9. Lot traceability

The file pairs each clause with a short statement of what it obliges the supplier to do. Record retention, for instance, means holding records for a stated period.